A caller who holds any role in a self-hosted Claude Managed Agents deployment can run a session in every environment there, and so gains the network and files available to that environment's workers. The server API key likewise has no environment that is closed to it. Environments therefore can't separate one trust level from another. The unit that corresponds to one tenant at one trust level is the deployment.